Claude Tag, which is Claude in Slack, sorts its usage into spend categories: `engaged` when a person addressed Claude in a channel or thread, `proactive` when Claude responded without being addressed, `scheduled` for scheduled routines, `monitoring` for watching a channel on request, and `dm` for direct messages. The legacy Claude Enterprise report `GET /v1/organizations/analytics/usage_report` shows a value per category with `group_by[]=claude_tag_category`. Keeping only chosen categories is the job of the `claude_tag_categories[]` filter, which never matches uncategorized usage.

```http
GET /v1/organizations/analytics/usage_report?starting_at=2026-03-01T00:00:00Z&claude_tag_categories[]=scheduled
```